Precise URLs are usually sufficient, without more, to tell a service provider where allegedly infringing content sits. That is the view of the ip-legal takedown skill in Anthropic's claude-for-legal repository, which says "usually" rather than always and tells the drafter to be precise. The statutory test that the URLs have to meet is that a notice contain "information reasonably sufficient to permit the service provider to locate the material," a requirement found in §512(c)(3) of the DMCA.